**The Tenex AI diagnostic at Advantage Solutions**

Tenex, an AI transformation firm, was commissioned by the retail services company Advantage Solutions in early 2026 for an enterprise AI diagnostic. The diagnostic surfaced more than 50 active AI use cases at varying levels of maturity. It also made clear that Advantage needed governance, fluency and a clearer set of priorities. Anthropic's case study reports that the number of AI use cases surfaced organically across the business later reached more than 100.